# Worked example: setting up a second team in Claude

A design agency already has one Claude Team plan and wants a separate team for a new studio. Maria, who works at the agency, takes on the setup.

**Choosing the route.** Multiple teams are possible on Team plans, and the way to get them is to buy more than one Team plan. Maria therefore goes straight to the team creation page, where the process begins with naming the team. Had the agency wanted several Enterprise plans, her step would have been to reach out to Anthropic's Sales team.

**Picking the email address.** Whoever creates the account must use a business email address, so Maria uses her agency address, maria@example.com, and not her personal Gmail address. This choice has a second effect: the domain used to create a Team or Enterprise organization becomes the allowed email domain for its members. For the new team, that domain is @example.com.

**Making room for other addresses.** Two of the studio's designers use @gmail.com addresses. Public domains like @gmail.com, @yahoo.com and @hotmail.com can be allowed for members other than the creator. Maria is an Owner and the new organization is not using domain capture, so she can add the domain herself. Under Domains she clicks "Add or edit domains," enters the Gmail domain in the "Update organization email domains" modal, clicks "+" and then clicks "Save."

The studio's team now has two allowed domains: the agency's own domain from account creation and the public one that Maria added.